Setting up a new proxy is the last step after the machine for Claude Code's self-hosted Agent Proxy is exposed. Build it on a new VM or pod, with a new Agent Proxy key, new certificate authorities (CAs), and a new cloud identity if it needs one. Don't reuse the old proxy's files or backups. Apply your settings and request hook again from copies kept off the old machine. Start new runners last, with the old CAs removed from them.